The teacher has the final say on which learning component, or separable idea within a math standard, a check will target. Claude's proposal takes one plain teacher-worded sentence that includes any constraint, a single line on why, and a direct question, and building in Step 4 waits for the reply. A teacher who prefers another component, or several, resets the scope anchor; Claude restates it and its rationale in a line and fits all items to it. Anthropic's `k12-check-for-understanding` skill lays this out in Step 3.